# Design note: process flowcharts as living documentation in a Claude Project

**Problem.** A flowchart of a procedure is a snapshot. When the procedure changes, the chart falls out of date unless someone updates it, and redrawing it from the beginning each time repeats work already done.

**Approach.** We keep process mapping in one dedicated Project in Claude. Two kinds of material go into its Project Knowledge, where files for the Project are uploaded: the process documents themselves and our flowchart standards.

**Input quality.** We do not polish documents before uploading them, because Claude does not need perfect formatting to chart a process. Whether the material is a narrative description, a bullet list, a set of scattered emails or step-by-step instructions, Claude identifies the decision points, parallel workflows and conditional logic in it. We then refine the resulting chart with Claude in conversation.

**Update procedure.** When a procedure changes:

1. Start a new conversation inside the process mapping Project.
2. Describe what changed.
3. Have Claude update the specific sections affected.

An update message can be short, for example: "A sandbox setup step now comes before the data mapping session. Please update the implementation section."

**Rationale.** Within the Project, Claude maintains context on the existing diagrams and on our conventions. It can therefore revise one section while keeping it consistent with the rest, and the flowcharts evolve along with the organization.